Of 201 inbound threads that arrived in one Gmail inbox over fourteen days, none was correspondence from a person. Real inquiries did exist, but every one of them was filed under the `Leads` label instead of lying loose in the inbox. The observation covers a single inbox and a single two-week window, and it appears in the Gmail inbox traps guide that Anthropic includes in its Small Business plugin.